# Questions About Deploys and Long-Lived Claude Conversations

These answers cover Claude API models with preserved thinking: Claude Fable 5.2, Claude Mythos 5.2, Claude Fable 5.1, Claude Mythos 5.1, Opus 5.5+, Sonnet 5.5+ and Claude Haiku 5.5. On these models, each `thinking` block has a `signature` that records the top-level `system` prompt, the set of `tools` and every earlier message. A replayed transcript has to match that record.

**We released a new prompt template today. Which prompt does yesterday's conversation send?**
It sends the old one. Render the system prompt a single time when the conversation starts, save those bytes alongside the conversation, and send them on every later request. A restart, a deploy, a template update or a new client version does not change this.

**Is there ever a point where a fresh render is allowed?**
There are three deliberate boundaries: a new conversation, a reset that the user invokes, and a request after compaction that sends no thinking blocks. Record each boundary in your logs so that nobody files the prompt difference there as a bug.

**Our build number appears in a tool description. Does that matter?**
Yes. A tool's description and schema text stay frozen for as long as the conversation lives. A version string that changes counts as a re-render, and so does a refreshed token, a date or a live listing.

**Can we remove that build number from every conversation at once?**
As a rule, no. A fix that alters `system`, `tools` or the opening message is an edit to the checked record like any other. Conversations already in progress keep the values from their last successful request, with some exceptions, and new conversations start with the cleaned-up definition.